# Updating a team cheat sheet for Claude Code 2.1.160 to 2.1.162

An internal cheat sheet for Claude Code written before June 2026 may contain instructions that three releases made out of date. The table pairs each old line with its correction.

| Old instruction | What changed | Release |
|---|---|---|
| Type "workflow" in the prompt to start a dynamic workflow | The trigger keyword was renamed from `workflow` to `ultracode` | 2.1.160 (June 2, 2026) |
| Click a slash command in the autocomplete menu to run it | Clicking began filling the command into the prompt, and Enter ran it | 2.1.162 (June 3, 2026) |
| Pick Windsurf in the `/ide` menu | The entry was renamed Devin Desktop | 2.1.162 (June 3, 2026) |

Two of these rows need extra detail. After the keyword change, the word "workflow" no longer triggered a run, although asking for a workflow in your own words still worked. The new keyword `ultracode` was highlighted in violet in the prompt input.

The editor rename followed the rebrand of Windsurf itself. It applied to `/terminal-setup` and `/scroll-speed` as well as to the `/ide` menu, so references to those commands need the new name too.

One line is worth adding for VS Code users. Claude Code 2.1.161 (June 2, 2026) introduced a tip for garbled glyphs, which recommended either disabling terminal GPU acceleration or running `/terminal-setup`.